**Moving a streaming Claude client to Amazon Bedrock: any surprises?**

*We parse SSE ourselves against the Claude API and plan to run on Bedrock, maybe Foundry later. Is streaming still preview-grade there?*

No, Messages API streaming is stable on all of these platforms:

- Claude API
- Amazon Bedrock
- Amazon Bedrock's `bedrock-runtime` endpoint
- Claude Platform on AWS
- Claude Models on Google Cloud, both Anthropic managed and Google managed
- Microsoft Foundry

One exception matters for a hand-written parser. Streaming on the `bedrock-runtime` endpoint is stable, but that endpoint does not stream plain server-sent events (SSE). Code that expects the plain SSE format shouldn't be assumed to work unchanged against `bedrock-runtime`.